`max_tokens` takes two different values in the Claude Cookbook recipe "Building evals" (March 3, 2024), which uses the Anthropic Python SDK with `MODEL_NAME = "claude-opus-4-8"`. The code-graded leg-counting eval, where Claude is asked for an integer and nothing else, passes 5. The human-graded eval, made of open-ended questions with free-form answers, passes 2048.

```python
# Leg-counting eval, graded by code
response = client.messages.create(model=MODEL_NAME, max_tokens=5, messages=messages)

# Open-ended eval, graded by a human
response = client.messages.create(model=MODEL_NAME, max_tokens=2048, messages=messages)
```